**Where an Organization Owner uploads the skill zip file**

At the top of an organization's skills and plugins in Claude.ai there is an add button. On Team and Enterprise plans, an Organization Owner selects that button and uploads a zip file to give the organization the Prior Auth Review sample skill. The upload is the last step, following the download of prior-auth-review-skill, a thorough review with edits, and a check that the skills and code execution switches are on.